# How to Read One Time Window of Session Events on Amazon Bedrock

This procedure retrieves the events of a Managed Agents session for a chosen period, using the beta List Events endpoint on Amazon Bedrock.

**1. Address the session.** Put the session's ID in the path of a GET request. The events come back in an array named `data`.

```http
GET /anthropic/v1/sessions/{session_id}/events
```

**2. Choose the bounds.** Four query parameters accept date-time values. `created_at[gte]` and `created_at[lte]` include the boundary instant, while `created_at[gt]` and `created_at[lt]` exclude it. The names say "created", but the service compares all four with the event's `processed_at` value. An inclusive start with an exclusive end lets consecutive windows meet without sharing a boundary event:

```http
GET /anthropic/v1/sessions/{session_id}/events?created_at[gte]=2025-06-01T09:00:00Z&created_at[lt]=2025-06-01T10:00:00Z
```

**3. Pick a direction.** The `order` parameter sorts on `processed_at` and takes `asc` or `desc`. Leaving it out gives `asc`, which is chronological. Add `order=desc` to see the latest events first.

**4. Set the page size.** `limit` caps the results per page. Its default and its maximum are both 1000, so the parameter is only useful for requesting smaller pages.

**5. Follow the cursor.** To fetch the following page, copy `next_page` from the previous response into the `page` parameter. The cursor is opaque, so pass it along unchanged instead of parsing it or counting page numbers.

```http
GET /anthropic/v1/sessions/{session_id}/events?created_at[gte]=2025-06-01T09:00:00Z&created_at[lt]=2025-06-01T10:00:00Z&limit=200&page={next_page}
```